`nullable` is an example of a schema keyword that isn't part of JSON Schema. Claude Opus 5.6 and Claude Sonnet 5.6 return HTTP 400 when such a keyword appears in a structured-output schema or in the schema of a strict tool. The same two models have a second check on speed: `speed: "fast"` is a 400 unless the Fast Mode page lists it for the platform that receives the request.